**Q: Can I put someone in a breakout room ahead of time in the Zoom Windows Meeting SDK just by passing their name and the room's name?**

No, names are not what the call takes. Before rooms start, the Creator role preassigns a user with `IBOCreator::AssignUserToBO(userId, roomId)`, and both arguments are IDs. The Zoom plugin's breakout rooms example (Anthropic's knowledge-work-plugins repository) looks them up through `IBOData`, the Data role's read interface. It loops over `GetUnassignedUserList()` and compares `GetBOUserName(uid)` with the wanted name. It then loops over `GetBOMeetingIDList()` and compares `GetBOMeetingByID(rid)->GetBOName()` with the room name. If either lookup finds nothing, it logs an error and returns.

```cpp
for (int i = 0; i < unassignedUsers->GetCount(); i++) {
    const zchar_t* uid = unassignedUsers->GetItem(i);
    if (wcscmp(data->GetBOUserName(uid), userName) == 0) {
        userId = uid;
        break;
    }
}

for (int i = 0; i < roomIds->GetCount(); i++) {
    const zchar_t* rid = roomIds->GetItem(i);
    IBOMeeting* room = data->GetBOMeetingByID(rid);
    if (room && wcscmp(room->GetBOName(), roomName) == 0) {
        roomId = rid;
        break;
    }
}

bool success = creator->AssignUserToBO(userId, roomId);
```